**I learned to strip `fallbacks` when retrying a refusal with a token, so I strip it when resuming a pause too. Same thing, right?**

Those are two different requests with opposite rules. In Resumable Messages (beta on the Claude API, header `resumption-2026-10-08`), a retry on another model after a refusal leaves `fallbacks` out. Resuming a paused turn that uses server-side fallback keeps both `model` and `fallbacks` the same as before.

You don't need to edit `model` to reach the right model. Whichever one paused is the one that continues the turn. If the fallback model had already taken over when the pause happened, the fallback model carries on, even though `model` still names your original choice. The resuming request itself doesn't fall back if it's refused.